An unfamiliar event type has turned up in a Claude API response stream, or a developer wants an SDK example to follow before writing the code that reads such events. Either need is met by the same Claude Platform page, which also collects best practices. The feature is streaming, and the address is `https://platform.claude.com/docs/en/build-with-claude/streaming.md`.